**Missed the step to replace the worker token signing key during our self-hosted Claude Managed Agents upgrade. Too late now?**

No, you can still replace it after upgrading. It matters if you rotated the encryption key because it might have leaked: the earlier key plus an old backup still lets someone sign workers' tokens.

1. Stop running work.
2. Make sure that every server has stopped. On Docker Compose, run `docker compose stop cma-server`.
3. Delete the `worker_token_key` row from `store_config`.
4. Start the new release again, which creates another key.

On Docker Compose, use the running stack's directory throughout, and pipe the SQL in:

```bash
echo "DELETE FROM store_config WHERE key = 'worker_token_key';" \
  | docker compose exec -T postgres sh -c 'psql -U "$POSTGRES_USER" -d "$POSTGRES_DB"'
```